The control → track → prove framework is the approach to governing Claude Code spend on Google Cloud set out in the claude.com article "Manage costs and demonstrate ROI for Claude Code on Google Cloud" (October 27, 2026). Control means guardrails on usage, track means oversight of where spend happens, and prove means identifying the value that the spend produces. The article describes the three as a continuous loop. An organization begins with reasonable defaults, and as usage data comes in, it refines those defaults by role and by team.